In a tabletop-style storytelling app, players notice a growing pause before Claude's reply begins as a campaign gets longer. By default the app resends the whole conversation with each turn, and the developer wants to stop doing that, hoping for both quicker starts and a smaller bill.

Message threads, in beta on Claude Platform, stop the resending for as long as a thread lasts. They lower time to first token, which is the pause the players are complaining about.

The second hope does not come true, because threads do not lower cost. The model still reads the whole conversation. The saving on repeated context comes from prompt caching, which bills the repeated prefix at the cache-read rate instead of the input price. The developer should therefore keep `cache_control` on every request after adopting threads.